Where does a developer find every Mythos version covered for classifier refusals, the Messages API responses that end because a safety check declined the request? Neither Claude Platform on AWS nor Microsoft Foundry (hosted on Azure) qualifies, since both lists contain zero Mythos entries. Apart from the Claude API itself, the platforms that carry Claude Mythos 5.2, Claude Mythos 5.1 and Claude Mythos 5 together are Microsoft Foundry (hosted on Anthropic), Claude Models on Google Cloud (Google managed) and Claude Models on Google Cloud (Anthropic managed).